One lab member is preparing both a gene expression experiment and a chromatin accessibility experiment, and wonders whether the sample list looks the same for each. The nextflow-development skill in Anthropic's Bio-Research plugin (knowledge-work-plugins repository) gives a separate samplesheet CSV format for each nf-core pipeline, and these two differ in their last column. For rnaseq, it is `strandedness`, set to `auto` in the example:

```csv
sample,fastq_1,fastq_2,strandedness
SAMPLE1,/abs/path/R1.fq.gz,/abs/path/R2.fq.gz,auto
```

For atacseq, it is `replicate`:

```csv
sample,fastq_1,fastq_2,replicate
CONTROL,/abs/path/ctrl_R1.fq.gz,/abs/path/ctrl_R2.fq.gz,1
```

Both formats begin with `sample`, `fastq_1` and `fastq_2`, and both examples use absolute paths to the R1 and R2 FASTQ files. He needs one file per pipeline, each with its own header, and either can be checked with `python scripts/generate_samplesheet.py --validate samplesheet.csv <pipeline>`.